**The `canUseTool` callback in the Claude Code SDK**

The `canUseTool` callback brought tool confirmation support to the Claude Code SDK in version 1.0.59, released on July 23, 2025. That version also allowed SDK users to specify env for the spawned process. A separate release dated the same day, version 1.0.55, added the ability to capture error logging in the SDK.